**I already have a trained scVI reference and just got a new dataset. Is there a way to add it without starting over?**

Yes. The scArches reference-mapping guide in the scvi-tools skill of Anthropic's bio-research plugin (GitHub repository anthropics/knowledge-work-plugins) covers this as its third workflow, called "model surgery." scArches stands for single-cell architecture surgery, and this workflow extends an existing scVI reference model with new data.

It runs in three steps. The first, titled "Freeze Reference Layers," loads the reference model and records its latent representation before surgery. The second prepares combined data by labeling and concatenating the reference and query cells. The third is choosing a surgery approach: either `load_query_data`, which the guide recommends, or retraining on the combined data when the query is large.